**Q: I'm new to the Claude API's organization endpoints. I figured that adding a service account to a workspace would be a POST to the same path that lists them. Have I got that right?**

Yes. Create Service Account Workspace Member uses the same path as the list endpoint, with POST in place of GET:

```
POST /v1/organizations/workspaces/{workspace_id}/service_accounts
```

The only path parameter is `workspace_id`. Check your credentials before you send the request: this endpoint requires an OAuth access token with the `org:admin` scope, and it does not accept Admin API keys. The token comes either from `ant auth login --scope org:admin` or from a workload identity federation rule.